**Less re-explaining, a weekly paper report and a personal model test**

Describing your research to Claude again and again can be replaced by a workspace in which Claude already knows it. Keeping up with the literature can be handed to an agent that looks for new papers in your field and delivers a weekly report. Judging whether a newly released model does your work better becomes a matter of running a five-task benchmark. These are the three projects that learners make in AI Fluency for Scientists, the beta course on Claude Academy.